A TLS proxy on the Docker host is how a Docker Compose deployment of self-hosted Claude Managed Agents serves clients on other machines once it's upgraded from 0.14.0 or earlier. Include the proxy in your upgrade plan if any of your clients are remote. The reason is a change in releases after 0.14.0, where `127.0.0.1` is the only listening address for port 8400.